**`content` arrays across Managed Agents events**

`content` is an array of blocks that holds text in three Claude Managed Agents events (beta `managed-agents-2026-04-01`): the client's `user.message` and `user.custom_tool_result`, and the agent's `agent.message`. A text block has this shape in all of them:

```json
"content": [{ "type": "text", "text": "..." }]
```

`user.tool_confirmation`, the answer to a tool call paused for approval, is built differently. It carries `tool_use_id`, the `id` of the paused event, and `result`, which is `allow` or `deny`.